Price modifiers are Claude API request parameters billed at a premium over the standard rate; `speed` and `inference_geo` are two of them, and other parameters can belong to the group as well. Their effect does not appear in token counts alone. A cost profile therefore searches the request-building code for any request that sets one, and takes the applicable rates from Anthropic's current Pricing page.